Every Monday, Hiroshi saves a copy of his university lab's fallback Claude Code configuration and compares it by eye with last week's copy, only to learn when it was last edited.

The Claude API already reports that date. `GET /v1/organizations/claude_code/managed_settings/rbac_group_default` returns a `BetaClaudeCodeRBACGroupDefaultManagedSettings` object whose `updated_at` field says when the default Claude Code managed settings last changed. The value is a date-time string in RFC 3339 format:

```json
"updated_at": "2019-12-27T18:11:19.117Z"
```

If no default settings are set, `updated_at` is `null`, so Hiroshi's code should handle that before parsing a date. The call belongs to the Claude Code Managed Settings API, which is in beta and available to Claude Enterprise organizations only. It requires the header `anthropic-beta: ce-claude-code-managed-settings-2026-10-06` and an organization-level Admin API key with the `read:claude_code_managed_settings` scope.